Several teams share one AWS account at an online retailer. An administrator writing access rules for Claude apps gateway, the private endpoint between Claude Code and Amazon Bedrock, notices that stored secrets get random letters added to their identifiers. Her quick fix is to end the pattern with an asterisk.

That fix grants too much, because a `*` wildcard would also match other secrets in a shared account. The secrets-read policy in Anthropic's AWS example, a working example rather than a supported production deployment, keeps one ARN per secret. Each ends in `-??????`, which matches exactly the six random characters that Secrets Manager appends:

```json
"Resource": [
  "arn:aws:secretsmanager:${AWS_REGION}:${ACCOUNT_ID}:secret:gateway-jwt-secret-??????",
  "arn:aws:secretsmanager:${AWS_REGION}:${ACCOUNT_ID}:secret:gateway-oidc-client-secret-??????",
  "arn:aws:secretsmanager:${AWS_REGION}:${ACCOUNT_ID}:secret:gateway-postgres-url-??????"
]
```

The shell substitutes the region and account ID when the file is written. The policy allows `secretsmanager:GetSecretValue` and `secretsmanager:DescribeSecret` on these three ARNs, and goes on the ECS execution role or the EKS IRSA role.